`expires_at`, `principal` and `scope` are three fields included with each API key in a Claude Admin API response. `expires_at` gives the time the key expires, and it is `null` when the key has no expiration. `principal` gives the identity the key acts as, and `scope` gives where the key can work. A `null` means something different in each of the first two fields: no expiration in `expires_at`, and a workspace key in `principal`.